**Questions and answers: roles, groups, collaborators and preferences in the Compliance API**

*How does Anthropic's Compliance API show the permissions of a role?*
Compliance roles are listed per organization with `GET /v1/compliance/organizations/{org_uuid}/roles`. Appending `/{role_id}` gets a single role, and `GET /v1/compliance/organizations/{org_uuid}/roles/{role_id}/permissions` lists the permissions of that role.

*Are compliance groups nested under an organization in the same way?*
No. Group paths contain no organization identifier. `GET /v1/compliance/groups` lists compliance groups, `GET /v1/compliance/groups/{group_id}` gets one group, and `GET /v1/compliance/groups/{group_id}/members` lists the members of a group.

*Which endpoint shows who collaborates on a project?*
`GET /v1/compliance/apps/projects/{project_id}/collaborators` does. It lists three things: the users, the groups and the organization-wide grants on the project.

*Does the collaborators endpoint also cover what is attached to the project?*
Attachments have a separate endpoint. `GET /v1/compliance/apps/projects/{project_id}/attachments` lists the files and documents attached to a project.

*Can the API list the personal preferences of an organization's members?*
Yes. `GET /v1/compliance/organizations/{org_uuid}/user_preferences` lists organization members' personal preferences. This endpoint is in beta.

*What do the role and group endpoints have in common?*
Each set has three levels: a list, a single item selected by ID (`{role_id}` or `{group_id}`) and a sub-list. For roles the sub-list holds permissions, and for groups it holds members.